**When a description of the output is not enough**

How terse should a summary line be, and how much explanation should follow it? A prose description by itself conveys such things less clearly than a worked sample. Authors of Agent Skills on Claude Platform, the instruction packages that Claude loads when relevant, can therefore show an input beside its intended output, just as they would in an ordinary prompt. Where the quality of a Skill's results hinges on seeing samples, this approach is the recommended one, and it goes by the name examples pattern.